**Getting results in the shape you'll use**

A finance lead at a mid-sized company keeps retyping Claude's peer comparisons by hand. Some weeks he needs rows and columns for a slide, and other weeks he needs a few paragraphs for a board memo, but his prompts only ever list the metrics.

Include the output format preference in financial analysis prompts to Claude, whether that is a table, bullet points or a narrative. For the slide, he can request the last 8 quarters of revenue and EBITDA margin for CRM, NOW and WDAY and add "present this as a table." For the memo, the same request ends with "write this as a narrative." The desired format sits alongside tickers, exact metric names and time periods as a standard part of a specific prompt.